Mei tracks spending for a customer support platform. She reads that Anthropic's filtered web search uses fewer input tokens and assumes the bill will drop. Her assumption needs checking.

Dynamic filtering has Claude write code to filter search results before they enter context, and Anthropic says token costs vary with how much code the model needs to write. In Anthropic's evaluation published February 17, 2026, price-weighted tokens decreased for Claude Sonnet 4.6 on both benchmarks, BrowseComp and DeepsearchQA, but increased for Claude Opus 4.6. The direction of the change differed between the two models. To understand one's own costs, Anthropic recommends evaluating the tool against a representative set of web search queries that the agent is likely to encounter in production. Mei's next step is to collect typical queries from her support agent and measure them before forecasting.